A bank's helpdesk agent finds a popular tip for stale Office add-ins, "just delete the `Wef` folder", and is about to try it on a loan officer's Windows PC. The `debug` command of Anthropic's claude-for-msft-365-install plugin warns that on Windows this wipe is destructive. The Claude for Office add-in's chat history, skills, MCP registrations and memory live inside the same tree:

```
%LOCALAPPDATA%\Microsoft\Office\16.0\Wef\webview2\…
```

Deleting the folder removes the officer's conversations along with the manifest cache, and Anthropic cannot restore them. If anyone is about to do it, the plugin's `:export-data` command should be run first. For a stale centrally deployed update, the `debug` command prefers waiting out the service cache or redeploying with a fresh `<Id>` over deleting the cache by hand.